Every Friday, an operations analyst at a bike-sharing company opens a Claude settings page and copies the permitted network ranges into a spreadsheet, to compare them with the company's inventory. A developer wants to replace that chore with a script.

The Admin API offers `GET /v1/organizations/ip_allowlist`, in beta under `anthropic-beta: admin-ip-allowlist-2026-10-22`. The Python SDK sends that header itself:

```python
client = anthropic.Anthropic()

allowlist = client.beta.organization.ip_allowlist.retrieve()

print(f"ranges: {', '.join(allowlist.ip_ranges)}")
print(f"version: {allowlist.ip_ranges_version}")
```

The response is an object whose `type` is `ip_allowlist`. Its `ip_ranges` field holds the ranges, such as `"198.51.100.0/24"`. The `ip_ranges_version` string identifies this list and is required for a later update. The `enforcement` field gives the state of the allowlist. While the allowlist is on, the script must run from a listed address.